`enforced_spend_limit_reached`, like every Claude API error code, has its own class or constant in the SDKs, named after the code. In the latest SDK versions the names are:

| Language | Name |
|---|---|
| Python | `anthropic.EnforcedSpendLimitReachedError` |
| TypeScript | `Anthropic.EnforcedSpendLimitReachedError` |
| Ruby | `Anthropic::EnforcedSpendLimitReachedError` |
| Java | `com.anthropic.models.EnforcedSpendLimitReachedException` |
| PHP | `Anthropic\EnforcedSpendLimitReachedException` |
| C# | `Anthropic.Models.AnthropicEnforcedSpendLimitReachedException` |
| Go | `anthropic.ErrorCodeEnforcedSpendLimitReached` |
| Rust | `ErrorCode::EnforcedSpendLimitReached` |

This particular code signals the monthly spend cap. A branch for a specific code goes before any broader branch.